Nothing is logged as an error, but a video-captioning agent has sat still for twenty minutes. It greeted the user, described its plan, called `bash` to inspect the files, and then went quiet. The developer is about to add a timer that kills and recreates sessions.

Look at the worker first. In self-hosted Claude Managed Agents, a worker is the process that runs tools such as `bash`, and it polls the session's environment for calls. When no worker is polling, Claude still replies, which makes the setup look healthy, but the session waits without an error at the first call that needs a worker.

Get a worker polling that environment, and the session continues once the worker runs the call. If a worker is already polling, check the session's memory stores, because a session also stalls when they fail to mount.